**Q: A teammate mentioned "projects" in Claude Code. I assumed that was just another word for a repo, or maybe for a scheduled task. Is it?**

It is neither of those. A project in Claude Code is ongoing work that Claude coordinates across parallel cloud sessions. A cloud scheduled task (formerly a routine, in research preview) is something different: a saved configuration of a prompt, one or more repositories, and a set of connectors, run automatically on a schedule, an API call, or a GitHub event. The two features do connect. A scheduled task can be created from a project, and it then appears in that project's **Scheduled tasks** view.